Claude Tag's attribution rule for work that Claude picks up on its own assigns the spend to a person in the Slack thread where the work happened. The first choice is the member whose message Claude acted on. If there is none, it is whoever mentioned Claude into the thread, and if no one did, the person who started the thread. When Claude, another app or a bot started the thread and no person is attributable, the spend has a null `claude_tag_user_id` in the Claude Enterprise Analytics API's beta cost endpoint.